**Reading token lifetime after a federation exchange**

How long does the token from a Workload Identity Federation exchange last, and in what unit is that reported? When an AWS workload such as an EKS pod trades its identity token at `https://api.anthropic.com/v1/oauth/token` and the Claude API accepts it, the answer arrives as a number of seconds in the `expires_in` field. The credential itself sits beside it in `access_token`, and its value starts with `sk-ant-oat01-`.